**I assumed `/code-review` in Claude Code was reserved for a higher-tier plan and billed separately. True?**

Neither part is right. The `/code-review` command, which asks Claude to look for correctness bugs in your branch's changes, is available on any plan. As for cost, the review runs inside your own Claude Code session, so it's counted like everything else you do in that session. If you're on a plan, it counts toward that plan's usage. If you pay through API billing, it shows up there the same way the rest of the session does. The alias `/review` is the same command, so the same applies to it.